# Code review: hardcoded styles in an MCP App for Claude

A developer submitted this stylesheet for an MCP App, an interactive interface shown inside a Claude conversation:

```css
.my-app {
  background: #FFFFFF;
  color: #141413;
  font-size: 16px;
  line-height: 1.4;
}
.card {
  background: #F5F4ED;
}
```

**The colors are light-mode values only.** `#FFFFFF` is what `color-background-primary` holds in light mode, but in dark mode it is `#30302E`. `color-text-primary` moves from `#141413` to `#FAF9F5`, and `color-background-secondary` from `#F5F4ED` to `#262624`. Claude's color tokens, which cover backgrounds, text, borders, and rings, all adapt to light and dark mode automatically. Literal hex values do not.

**The host already supplies these values.** MCP Apps automatically receive style variables from the host client as CSS custom properties. Referencing them is how an interface comes to feel native to Claude.

**The type settings have tokens too.** The 16px size is `font-text-md-size`, and `font-text-md-line-height` is 1.4. The other text sizes are `font-text-xs-size` (12px), `font-text-sm-size` (14px), and `font-text-lg-size` (20px). Line height is 1.4 for xs and sm as well, but 1.25 for lg. No font family is set, so add `font-sans` (`"Anthropic Sans, sans-serif"`). For monospaced text, `font-mono` is `"ui-monospace, monospace"`.

Suggested revision:

```css
.my-app {
  background: var(--color-background-primary);
  color: var(--color-text-primary);
  font-family: var(--font-sans);
  font-size: var(--font-text-md-size);
  line-height: var(--font-text-md-line-height);
}
.card {
  background: var(--color-background-secondary);
}
.button {
  background: var(--color-background-inverse);
  color: var(--color-text-inverse);
}
```

The added button uses `color-background-inverse`, which is `#141413` in light mode and `#FAF9F5` in dark mode, paired with the inverse text token.